Yuki is a freelance IT consultant preparing a handover document for a client, a small furniture retailer that plans to link its sales and customer software to Claude. She wants the document to record, by exact name, everything the connector makes available to Claude.

The Claude marketplace listing for Bigin by Zoho CRM answers this under its "Tools" heading. The Zoho Bigin connector exposes four tools:

```
ZohoMCP_executeTool
ZohoMCP_getFeatures
ZohoMCP_getSchema
ZohoMCP_listTools
```

All four names begin with the prefix `ZohoMCP_`, followed by `executeTool`, `getFeatures`, `getSchema` or `listTools`. Yuki can copy the identifiers into her handover document as written, keeping the capitalization and the underscore, and note that they belong to the connector that its listing describes as letting users manage their sales pipeline and customer relationships directly through AI.